**Worked example: a new organization that Refresh can't find**

Priya administers her company's cloud accounts in Anthropic's Verification Portal. Last month she linked an AWS account by working through the three parts of the linking process: she identified the account, granted verification access, and verified it.

This morning, her team created a Claude Platform organization. Right afterward, Priya clicks **Refresh** on the linked AWS account, and the portal answers with “No Claude Platform organization was found for this account”.

Her first question is how old the organization is. It was created moments ago, which is the case where the right move is to click **Refresh** again in a few minutes. She leaves the page, returns a little later, and tries once more.

Suppose the same message comes back. Priya can then turn to either her Anthropic account team or Anthropic support (https://support.claude.com/en/articles/9015913-how-to-get-support). A request about a linked cloud account should carry three details, so she drafts this note:

```text
Organization name: Example Robotics
Account ID: <ID of the linked AWS account>
Exact message: "No Claude Platform organization was found for this account"
```

She copies the message word for word instead of writing “Refresh failed”. The exact text is one of the three requested items, and it also separates her case from a different **Refresh** message about an organization that another Verification Portal profile already manages.